**I maintain an MCP server and want to test against an upcoming spec before it's locked down. When can I get SDK builds, and how long do I have to report problems?**

Look for betas 1.5 months before the specification release. SEP-3398, the Model Context Protocol (MCP) process proposal accepted on 2026-10-14, has Tier 1 SDKs (a tier defined by the MCP SDK tiering policy) publish beta versions at that point, supporting the frozen specification scope. Client and server developers then have half a month to report issues before hard freeze, which starts 1 month before release and admits only emergency changes. Each beta's release notes identify the target specification release, the available functionality, the known gaps, and where to report feedback.